**Trying connector sign-up away from the listed server**

Experiments with the beta **Continue with Claude** flow run on a copy of the connector and its authorization server, one the listing never points to. That copy doesn't take the main OAuth app's client ID. The developer makes a second app in the Claude Console, matches the main app's client type and setup, enters the copy's redirect URI, and hands the copy the new client ID. This second app, which may remain unpublished, is the test app, and the copy is the test server.